A false sense of precision is the risk Anthropic sees when a team simply points Claude at a data warehouse and lets agents run. Stakeholders who were once guided toward carefully curated datasets by infrastructure, documentation and expertise are cut off from those guides in such a setup. Anthropic nonetheless regards LLMs as an extra route to self-service analytics that sidesteps the drawbacks of traditional approaches. Both the opportunity and the caution appear in the company's June 2026 article "How Anthropic enables self-service data analytics with Claude".